Trusting a private certificate authority is a conditional part of allowing a Git host on a self-hosted Claude Managed Agents server. It applies when the host's certificate comes from such an authority. In the setup sequence, you list the host under `git.allowed_hostnames` in the settings file, handle the case of a private address if there is one, trust the authority, and only then apply the change.